Employees at a company on an Enterprise plan with a HIPAA-ready configuration ask their Primary Owner to let them question Claude while taking Claude Academy courses. He finds the switch, but it won't move, and he suspects that his role has lost a permission.

His role isn't the cause. The switch is Claude in Academy, the organization setting that controls whether users can use Claude while they learn in Claude Academy, and it isn't available to organizations with a HIPAA-ready configuration. There the toggle is locked and shows "Your organization's policy doesn't allow changing this setting."

What he can tell the employees is that Claude's features in Claude Academy, such as Ask Claude and Quiz me, are unavailable through the organization. They can still sign in to Claude Academy and view courses.